**The `branch|staged|modified` cache format in a Claude Code status line script**

`branch|staged|modified` is the single pipe-delimited line in which Claude Code's git-caching status line example stores git state. Outside a git repository the script writes `||` instead, and the Python and Node.js versions also write `||` if a git command fails. Python and Node.js split the line on `|` when reading. Bash writes and reads it this way:

```bash
echo "$BRANCH|$STAGED|$MODIFIED" > "$CACHE_FILE"
IFS='|' read -r BRANCH STAGED MODIFIED < "$CACHE_FILE"
```